Before planning next quarter, an engineering manager wants to know who owns a pending change to the standard for delivering agent instructions and how far along it is. She reread the responsible group's charter twice and found no owners or status.

She was looking in the wrong place. For the Model Context Protocol (MCP) Skills extension, which carries agent skills (structured instructions for agent workflows), proposals, implementation work and coordination are tracked in the issues of the modelcontextprotocol/ext-skills repository. Owners, progress and priorities are maintained in those issues rather than in the Skills Over MCP Working Group charter. The issues link to SDK or client issues where the implementation lives. She should open https://github.com/modelcontextprotocol/ext-skills/issues, find the item, and follow its link to the SDK or client issue her team depends on.